**Q: What was Figma looking for in an AI model, and why did Claude fit?**

Figma wanted a model that could do two things together: generate high-quality code and understand design intent and aesthetics. That was the goal of its evaluation as Anthropic's Figma case study reports it. Alex Mullans, a product manager at Figma, described model testing as recurring work: "We regularly evaluate various models." On the outcome, Mullans said that Claude "consistently delivers the right combination of speed, accuracy, and understanding user intent." This is Mullans's assessment from Figma's own evaluations, and the quote does not name a specific Claude model version.